A Claude Managed Agents (CMA) server on a private address is unreachable from self-hosted Kubernetes sandboxes until it is explicitly allowed, because the default egress rules exclude private ranges. Every session needs that connection, as each sandbox contacts the server itself. To allow it, describe the server in the `cma-sandboxes` Helm chart's `egress.cmaServer`, using `pods` for one running in the cluster or `cidr` for one outside it. Either choice makes the chart add the `cma-sandbox-to-server` policy.